An agent with many dynamic workflow runs open at once can reach a ceiling in Claude Managed Agents (beta): 10 open runs, by default. A further start at that point is refused and no run is created. The client finds out from a `workflow_run.error` event whose `workflow_run_id` is `null` and whose `error.type` is `max_workflow_runs_error`. No other event carries that error type, so a handler that reads only `workflow_run.status_ended` will not see the refusal.